**I assumed I could attach a memory store halfway through a session, the same way I attach files. Is that supported?**

It isn't. In Claude Managed Agents (beta), a `memory_store` resource can be attached only at session-create time, meaning in the CreateSession request, `POST /v1/sessions` (`client.beta.sessions.create` in Python and TypeScript).

The call you use for files is AddResource, `POST /v1/sessions/{session_id}/resources`, exposed as `client.beta.sessions.resources.add`. That endpoint attaches `file` or `github_repository` resources to an existing session and cannot add a memory store. Decide which memory stores a session needs before you create it. If an existing session lacks one, create a new session and attach the store during creation.